A plant's automation developer is reviewing how Claude will talk to the CAD system when it copies and resizes an old part. He wants to know which rules the calls must follow before he lets anyone try it.

In the Claude for Manufacturing plugin, `adapt-prior-model.md` describes opening a prior model, applying parameters and saving the result as a new document. It routes every step through the adapter surface in `cad-adapter.md`, and all the connector behaviors listed there apply:

- `run(context)` is used.
- `print()` is the only output.
- `readOnly: true` is set on every inspection call.
- Each call stays under about 25 seconds.
- The Design workspace is active.

So when the procedure lists bodies and sketches or reads a version number, that call carries `readOnly: true`. The same rules hold for both callers, `design-space-explore` and `rfq-to-quote` path B.